Every quarter, Olu downloads a report from the company's document app, finds it on his desktop and attaches it to a Claude chat to go through the numbers. He'd like to skip the middle steps.

With file transfers with connectors, a beta feature, he can ask Claude for the file directly: "Get the Q3 report from my Finance folder." The app has to come from the connectors directory and have file support, and on Team and Enterprise plans the feature is off until an owner turns it on.

Saving follows the permission Olu set for that connector tool, so that setting governs how the save proceeds. In a chat, the report is saved to that chat. Claude can open it there to work on it, and Olu can open or download it from the chat himself.